**Q: My framework parses the Zoom webhook JSON for me. I can just turn the object back into a string and verify the signature on that, right? It's the same data.**

No, that approach is a common cause of failed verification. A re-serialized body can have different whitespace or key order from the request Zoom sent. The data may match while the bytes differ, and the HMAC (the keyed hash used for the signature) then fails the check, giving a 401 or "Invalid signature" error.

The webhooks troubleshooting guide in the Zoom plugin, part of Anthropic's knowledge-work-plugins repository, says to verify signatures using the exact raw request body bytes. Capture the raw body before JSON parsing happens, and use those bytes for verification.